**Extracting details from bills and vendor statements**

Vendor, amount, due date, and line detail are among the things a business needs from every bill it receives. The Claude for Small Business plugin extracts them whether the bill or vendor statement sits in the accounts payable (AP) inbox, arrives as an uploaded PDF, or was photographed with a phone. Handling the stack of bills from start to finish is the job of the skill called `ap-processor`.